A hardware store's project helper adds items to a customer's basket through a tool. Its developer assumes that any tool call present in a finished turn is one Claude meant to complete.

Two cases on the Claude API break that assumption. A `refusal` stop reason can arrive while a `tool_use` block is only partly written, so that turn's tools must never execute. The second case follows a fallback: a turn ending in `end_turn` may still carry the call that the refusing model had made. Seeing `end_turn` alongside a `tool_use` block is therefore also a signal to leave without running anything.

In the TypeScript SDK's beta streaming tool runner, both exits sit right after the turn's final message:

```typescript
// inside: for await (const messageStream of runner)
const message = await messageStream.finalMessage();
const hasToolUse = message.content.some((b) => b.type === "tool_use");
if (message.stop_reason === "refusal") break;
if (hasToolUse && message.stop_reason === "end_turn") break;
```